A warehouse stock bot uses its own lookup function, run through the Anthropic SDK's Messages tool runner, the helper that executes your tools and returns their results to Claude. The developer set up tracing on the Claude API side only. His traces show model requests, but there is a blank gap where his lookup ran.

The missing OpenTelemetry spans, or trace steps, come from the SDK inside his application, and the API doesn't emit them. Three kinds are involved:

* `anthropic.messages.tool_runner`, covering the tool runner call
* `anthropic.custom_tool_use`, covering a run of his own tool
* the client span for each request, such as the `anthropic.messages.create` client span

To get them, he has to set up SDK tracing. SDK tracing and API tracing can each be used alone, and setting up both puts a request's SDK and API spans in one trace.